# Review Comments: An Internal Summary of Managed Agents Webhooks

A developer drafted a short summary for teammates who were about to integrate Claude Managed Agents webhooks, the beta feature that notifies an HTTPS endpoint of major state changes in agent sessions and related resources. The draft read:

```text
Beta header: webhooks-beta
Transcripts: removed when the session goes idle
HIPAA: webhooks are rated separately from sessions
Data-handling status applies to: /v1/sessions
```

The reviewer left four comments.

**Line 1.** The value is wrong. Webhooks require the beta header `managed-agents-2026-04-01`. Teammates who are new to Claude Platform may also want a definition: a beta header grants access to experimental features and new model capabilities ahead of their arrival in the standard API.

**Line 2.** Going idle only means that the agent is awaiting input. Sessions are stateful resources, and a transcript stays until you delete it.

**Line 3.** Webhooks have no HIPAA rating of their own. Managed Agents is not eligible for HIPAA, and all of its sub-features fall under that status.

**Line 4.** Two endpoints are missing. The status covers `/v1/agents` and `/v1/environments` as well as `/v1/sessions`. The summary should also state the zero data retention (ZDR) half of the status.

The corrected version:

```text
Beta header: managed-agents-2026-04-01
Transcripts: persist until we delete them
HIPAA: not eligible, all Managed Agents sub-features
ZDR: not eligible, except self-hosted Managed Agents under Legacy ZDR
Data-handling status applies to: /v1/agents, /v1/sessions, /v1/environments
```